"API key" in the Claude Console means a Developer API key, the kind of key that works with APIs that call Claude, such as Messages, Files, and Managed Agents. The Console lists these keys on its **API keys** page. Developer API keys come in more than one type, including personal keys and service account keys. A service account is a named identity in your organization that isn't a person.